# How to Read One Compliance Review Case with curl

These steps fetch a single compliance review case from the Claude API at `api.anthropic.com`. Such a case records an organization's messages that Anthropic flagged and sent to the organization to review. The endpoint is Get Review Case, which is in beta: `GET /v1/compliance/review/cases/{case_id}`.

**Step 1. Get a key with the right scope.** An Admin API key that holds the `read:compliance_review_cases` scope can call this endpoint. Store it in the environment variable `ANTHROPIC_API_KEY`.

**Step 2. Set the case ID.** The only path parameter is `case_id`, a string. Case IDs start with `rvc_`, so the value has the form `rvc_...`. Put it in a variable named `CASE_ID`.

**Step 3. Send the request.** The key goes in an `Authorization` header as a bearer token:

```bash
curl https://api.anthropic.com/v1/compliance/review/cases/$CASE_ID \
    -H 'anthropic-version: 2026-10-21' \
    -H "Authorization: Bearer $ANTHROPIC_API_KEY"
```

**Step 4. Decide on the optional headers.** Get Review Case accepts two of them. The first, `anthropic-version`, is a string, and the command above sets it to `2026-10-21`. The second, `anthropic-beta`, is an array of AnthropicBeta values, and the command above leaves it out.

**Step 5. Read the result.** A successful call returns status 200 with a `BetaComplianceReviewCase` object as JSON. Each call reads the one case named in the URL, so a second case needs a second request with its own `rvc_...` ID in `CASE_ID`.